Kwame handles sales operations at an event technology company. Some reps record calls and keep everything in shared systems, while a few contractors work only from their own notes and spreadsheets. He asks how both groups could give Claude the information it needs.

The Sales plugin in the Claude marketplace supports two ways of working. In the first, a user connects tools via MCP (Model Context Protocol) for richer context. The listing names four kinds: a CRM, a call transcription platform, enrichment tools and chat. In the second, a user works standalone by pasting notes, uploading CSVs and describing the situation. Kwame's in-house reps can take the connected route, linking the CRM and the service that transcribes their calls. The contractors can paste their notes, upload a CSV of deals and explain in writing where each one stands.